`ambiguous`, `gold_suspect` and `answerable_from_memory` are the flags that a per-case eval auditor, a model call reviewing a single case of a Claude eval, applies to the case itself. `ambiguous` means that two careful experts could reasonably disagree on the correct answer. `gold_suspect` means that the reference answer looks wrong, incomplete or arguable. `answerable_from_memory` means that a well-read model could answer without doing the intended work. A catch-all named `other` takes anything else that would make the case's result misleading.